A developer who retries a refused Claude API request on another model can attach a credit token taken from the refusal. Ten models support this: two Sonnet models (`claude-sonnet-5-6`, `claude-sonnet-5-5`), three Opus models (`claude-opus-5-6`, `claude-opus-5-5`, `claude-opus-5`), two Mythos models (`claude-mythos-5-2`, `claude-mythos-5-1`) and three Fable models (`claude-fable-5-2`, `claude-fable-5-1`, `claude-fable-5`). Using the token on the retry is called fallback credit redemption, which is in beta under the header `fallback-credit-2026-07-01`.